**Why a Claude Code feature can lag one session behind**

Some Claude Code features are switched on by feature flags, which are values that Claude Code fetches from Anthropic. A feature that depends on such a flag is called flag-gated. Having the right version of Claude Code installed is therefore not always enough for the feature to show up, because the flag also has to reach the machine.

Three events can produce a session in which a flag-gated feature is absent. The first is a fresh install: the very first session after you install Claude Code can lack the feature. The second is an upgrade to a version that adds the feature, where the first session on the new version can lack it. The third involves no change on your side at all. When Anthropic turns a feature on, your first Claude Code session after that change can still be missing it.

The gap normally lasts one session because Claude Code keeps what it fetches. When it retrieves its feature flags during that first session, it saves them on the machine. The next time you start Claude Code there, the saved flags are in place and the feature is available.

The saved flags are stored on the machine where the fetch took place, so the benefit applies to the next start on that same machine. The mechanism also depends on the fetch taking place. Claude Code skips it in some sessions, for example when `CLAUDE_CODE_DISABLE_FEATURE_FLAGS` is set to a value that turns fetching off.